Notability Learn, the AI study layer in the Notability note-taking app, provides three kinds of study material, and Claude writes all of them. Flashcards are generated from a user's notes and answered a request users had made for years. Multiple-choice quizzes carry an "Explain This" button, with Claude producing both the questions and the explanations. Live Smart Notes let a student record audio while Claude builds a structured summary of the recording in real time.